**Fastest Claude model for a time-sensitive app? And what do I put in `model`?**

Use Claude Haiku 5.5, whose model ID is `claude-haiku-5-5`. For speed-critical applications it gives the fastest response times while keeping high intelligence. Here is a Messages API call with the Anthropic Python SDK:

```python
import anthropic

client = anthropic.Anthropic()

message = client.messages.create(
    model="claude-haiku-5-5",
    max_tokens=1024,
    output_config={"effort": "low"},
    messages=[
        {"role": "user", "content": "Describe a desk lamp in 2 sentences."}
    ],
)
```

The `output_config` line sets effort, which is Claude Haiku 5.5's main control for speed and cost, and `low` is its cheapest and fastest level. Check the output quality against your own requirements too, since the right model is the one that fits your needs on both speed and quality.